**`connector_request_blocks()` (Anthropic Rust SDK, beta)**

`client.beta().organization().connector_request_blocks()` has four beta methods in the Anthropic Rust SDK. Three of them use the path `/v1/organizations/connector_request_blocks/{directory_connector_id}`: `set(ConnectorRequestBlockSetParams)` with `POST`, `retrieve(ConnectorRequestBlockRetrieveParams)` with `GET`, and `delete(ConnectorRequestBlockDeleteParams)` with `DELETE`. `set` and `retrieve` return `BetaConnectorRequestBlock`, while `delete` returns `BetaDeletedConnectorRequestBlock`. The fourth, `list(ConnectorRequestBlockListParams)`, calls `GET /v1/organizations/connector_request_blocks` and returns `Page<BetaConnectorRequestBlock>`.

```rust
// params: ConnectorRequestBlockSetParams; returns BetaConnectorRequestBlock
client.beta().organization().connector_request_blocks().set(params).await
```